A hobbyist deploys an autonomous agent that builds apps from GitHub issues, starts a run, and opens AWS's log viewer to follow along. None of the container's Python log messages are there, and she wonders whether she missed a setup step.

Her symptom matches one recorded in LEARNINGS.md, the deployment notes in Anthropic's archived repository anthropics/riv2025-long-horizon-coding-agent-demo. The notes say Python `logger.info()` calls from inside the container may not appear in CloudWatch, even after two earlier problems were fixed: the `-DEFAULT` suffix on the log group name and the IAM permissions.

One detail narrows the search. The log stream named `otel-rt-logs` is created, which confirms that the ADOT sidecar beside the agent initialized, yet the stream stays empty. If she sees that stream with nothing in it, the sidecar did start, and the gap is that no log lines reach the stream.